**Q: Does the claude-md-improver rubric actually give credit for writing down a project's weird gotchas? A teammate told me it does.**

Your teammate is right. The rubric that the claude-md-improver skill (CLAUDE.md Management plugin, anthropics/claude-plugins-official) applies to CLAUDE.md files has a 15-point criterion named Non-Obvious Patterns. A file earns all 15 points when it captures gotchas and quirks: known issues are documented, workarounds are explained, edge cases are noted, and unusual patterns come with a "Why we do it this way" explanation.

Partial coverage earns less. Some documented patterns score 10, minimal pattern documentation scores 5, and a file with no patterns or gotchas scores 0.